**`client.with_options()` (Anthropic Python SDK)**

`client.with_options(...)` overrides client settings for a single Claude API request. The resource call is chained directly after it.

```python
client.with_options(timeout=5.0).messages.create(
    max_tokens=1024,
    messages=[{"role": "user", "content": "Hello, Claude"}],
    model="claude-opus-5-6",
)
```

This request uses a 5-second timeout. The same form works for retries, as in `client.with_options(max_retries=5).messages.create(...)`. In the Anthropic Python SDK, the alternative is to hand `timeout` or `max_retries` to `Anthropic(...)`, which makes the value the default for all requests from that client.